**How to stop using Google sign-in for Claude**

Every Claude login screen, whether on claude.ai, the desktop app or a mobile app, offers "Continue with Google" and "Continue with email." If you have been using the first, you have been entering your Google email address and password in a modal and clicking "Next" to be authenticated. You can revoke that connection and rely on the second option alone.

Before you start, be aware of what replaces Google. You won't be setting a password, since Claude accounts can't have a dedicated password at this time. After unlinking, you log in through a link that Claude emails to you.

**Unlink the Google account**

1. In Google's list of connections, locate "Claude by Anthropic" and click it.
2. Click "See details."
3. Click the "Stop using Sign in with Google" button.

**Log in by email from now on**

1. Open Claude on the web, desktop or mobile.
2. Enter your email address in the email field.
3. Click "Continue with email" and use the login link that arrives.

**When you only want to repair Google login**

The three unlinking steps have a second purpose. If signing in with Google is giving you trouble and you'd like to keep using it, follow the same steps to clear the existing connection. Then go back to Claude and click "Continue with Google" once more, entering your Google email address and password in the modal if it asks and clicking "Next."